**`user.tool_confirmation`, then `user.custom_tool_result`**

`user.tool_confirmation` and `user.custom_tool_result` are the two replies, in that order, that a Claude Managed Agents custom tool call needs when its `evaluated_permission` is `ask`. The client confirms, waits for the server to echo the confirmation as `"allow"`, runs the tool and reports the output. For an `agent.tool_use` or `agent.mcp_tool_use` call marked `ask`, the Python reference client for async tools stops after the confirmation.

```python
{"type": "user.tool_confirmation", "tool_use_id": call.id, "result": "allow"}

{
    "type": "user.custom_tool_result",
    "custom_tool_use_id": call.id,
    "content": [{"type": "text", "text": text}],
    "is_error": False,
}
```